An engineer at a game studio exposes a bug tracker to Claude over an MCP tunnel in Claude Enterprise, using a Tunnel OAuth configuration. He corrected `resource` in the OAuth metadata hours ago, yet sign-ins still behave as though the wrong value were there.

The delay depends on how the metadata reads went. With a Tunnel OAuth configuration, or with split metadata, Claude saves two documents as a pair: the MCP server's metadata and the authorization server's metadata.

* When both reads succeed, Claude fetches both again at sign-in once the saved copy is older than 5 minutes.
* When one of the two reads fails, Claude can go on using the saved copy for as long as 24 hours.

A wait of hours fits the second case. A correction to either document, including his change to `resource`, has to wait, because the saved copy can't be cleared.